**Silly question maybe, but why would each eval row need its own `model` field when the whole run uses one Claude model?**

The field is there to record what actually answered, so fill it from the API response and not from your config. In the `/claude-api build-eval` layout, `cost_usd` is derived from each `results.jsonl` row's `model` × `usage`, which makes that value the thing that selects the price.

Reading it from the response buys you two protections. When you move to another model, the rows name the new one, so an old rate can't carry over. And if the change never reached the request, say because another setting overrode it, the rows still show the old model and the failed swap is visible. A value copied from config would only repeat what you intended.